**Minimal agent file for `ant apply`?**

*What goes where, and do I need to declare that it's an agent?*

Put a Markdown file under `agents/`. The frontmatter carries the agent's configuration, and the text below it becomes the system prompt. Here is `agents/summarizer.md`:

```markdown
---
name: Summarizer
model: claude-opus-5-6
---

You are a helpful assistant that writes concise summaries.
```

Create the agent on the Claude API with the `ant` CLI, version 1.30.0 or later:

```bash
ant apply agents/summarizer.md
```

This file has no declaration of its kind, and it doesn't need one. `ant apply` works out that it describes an agent from its path, which in this case is the `agents/` directory.